The newest-version request for Anthropic's zero data retention (ZDR) eligibility list, a Claude API call under the `platform-efs-attestation-2026-11-05` beta, can return a 404 error. Confirm two things when it does: that your company accepted the Platform Zero Data Retention terms, and that the credential belongs to the organization serving your customers ("end customers"). Access can take a few minutes. An error that continues, or an empty `data` list, is a matter for your account team. If your end customers apply to Anthropic directly, you don't get the list, and the 404 is expected.